**In my TypeScript Agent SDK app, `maxTurns` stopped long runs and an output style shaped the replies. Who does that work once Anthropic hosts the loop?**

Your client does. Claude Managed Agents (beta) runs the agent loop on Anthropic's infrastructure, and the tradeoff is that some things the Claude Agent SDK handled automatically move to your code.

For the turn limit (`maxTurns` in TypeScript, `max_turns` in Python), count turns on the client side. Output styles and slash commands get applied at one of two points: before you send a `user.message` event, which carries the user's input to the session, or after you receive an `agent.message` event, which carries the agent's text back. A slash command, for instance, can be expanded into ordinary text before the message goes out.